Over a year, an internal IT helpdesk bot on the Claude API gained abilities one at a time: resetting passwords, ordering laptops, booking rooms and many more. The code keeps them all in one list and sends that list with every call, even when an employee only asks about office hours. The developer wants to know whether this matters for spend.

Each ability is a tool, described to the model by a schema, and those schemas take up tokens in the request. A cost profile estimated from code asks two things about them: how many schema tokens are sent, and whether every request needs every tool.

The developer counts the tokens across the schemas, then compares the full list with what each kind of request uses. The office-hours question needs none of the laptop or room tools, and that gap goes into the profile.